A platform engineer is asked to give the research team its own choice of models in the Claude for Office add-in's picker, without changing what other staff see. The answer is `available_models` in the response of the bootstrap endpoint, the company-hosted HTTPS service that returns per-user configuration to the add-in. It is a model-picker override for one user, with the same semantics and entry forms as the manifest key of the same name. The value is a JSON array of model ids, `{id, label}` objects, or a mix:

```json
"available_models": [{ "id": "claude-opus-4-8", "label": "Opus 4.8" }, "claude-sonnet-5"]
```

Because the key is an override, returning only the one model being added is a mistake. The claude-for-msft-365-install plugin's bootstrap command says to list every model the user should keep.